`AnalyticsLinesOfCode` is an object in the organization Analytics API of the Claude platform. It reports how many lines of code were added and removed via Claude Code. The object has two fields, and both are numbers:

```
AnalyticsLinesOfCode object
  added_count: number
  removed_count: number
```

The `added_count` field holds the lines of code added, and the `removed_count` field holds the lines of code removed.